**Q: Our target is about to be acquired, so I care about clauses that kick in when ownership changes. How does the claude-for-legal M&A diligence schema record those?**

They go in the `change_of_control` column of the "M&A Diligence — Standard" schema, part of the corporate-legal plugin's tabular-review skill. The column asks whether the agreement addresses a change of control of the target, what triggers it and what happens. As a `classify` column, it draws its answer from a fixed list of six options:

```yaml
- id: change_of_control
  label: "Change of Control"
  type: classify
  options: [silent, consent_required, consent_not_unreasonably_withheld, automatic_termination, notice_only, counterparty_right_to_terminate]
  prompt: "Does the agreement address a change of control of the target? What triggers and what happens?"
```

The list keeps automatic_termination separate from counterparty_right_to_terminate, and consent_required separate from consent_not_unreasonably_withheld.